**Managing contractual obligations through Claude**

Creating, reading, listing or updating a contractual obligation from Claude is possible for obligations tied to Ironclad records, and it covers five fields: type, name, description, status and owner. It does not work without the Obligations add-on from Ironclad. Who can reach which obligation is governed by the repository-record permissions that the Ironclad product itself uses. These capabilities are known as the Obligation Management tools, and they are part of the Ironclad Contracts plugin.